Ravi runs a twelve-person agency that builds websites for restaurants. He has capacity to change one thing this quarter. Testing hurts most, while planning works well enough, and he fears that adopting AI across development means overhauling everything at once.

Claude Academy's AI-native SDLC playbook doesn't require that. It covers the software development lifecycle (SDLC) through plays, its core units, grouped under Plan, Design, Build, Test, Deploy and Maintain. The plays are modular, so organizations may prioritize transforming different stages at different times based on their own needs. Ravi can work on Test this quarter and leave Plan for later, while another company might start with Deploy. One check still applies: each play lists its dependencies under "Prerequisites," so he should read that list before committing. The Test play "Give Claude a feedback loop" has none.